An evaluation harness runs one prompt set against many Claude models. Its maintainer keeps a hand-written table of which reasoning modes each model allows, and the table goes stale whenever a model is added.

The Models API supplies this information in code. For a given model, `capabilities.thinking.types` reports which types of the Messages API `thinking` field it supports. Each key should be read by itself, without inferring one type's support from another's. Claude Opus 4.6, for example, accepts both `"adaptive"` and `"enabled"`, while Claude Opus 4.8 accepts `"adaptive"` and rejects `"enabled"`.

The harness still needs error handling, since a supported value can be rejected for another reason, such as the effort level. Claude Haiku 5.5 accepts `"disabled"` at `low`, `medium`, and `high` effort but returns a 400 error at `xhigh` or `max`.